`path` is an optional body parameter (string or null) of the beta Update a Memory endpoint in the Claude API on Amazon Bedrock. Setting it renames the memory, a text document in a memory store, to the path given. The rename does not change the memory's `id`. If the request leaves `path` out, the memory stays at its current path.

```json
{"path": "/archive/meeting-notes.md"}
```